**Preflight shows a green row for edit protection. So nothing can touch my legacy files now?**

A green row is not a guarantee, and the code-modernization plugin's `modernize-preflight` command gives this warning whether Check 7, its edit-protection check, shows ✅ or ⚠️. A permission deny rule covers Claude's file tools and the shell commands it recognizes, namely `sed`, `tee` and `> file`. It does not cover a script that opens the files itself.

The hard guarantee comes from the operating system. The command names two forms of it: a read-only mount, or a sandbox that blocks shell writes.